**Four approval mistakes the QuickDesign skill rules out**

The QuickDesign skill, part of the anthropics/claude-plugins-community repository, has Claude pause for approval of each banana edit (an edited image from a Nano Banana model) before running Seedance 2.0 R2V, the far costlier reference-to-video step. Its rules name several ways to get that pause wrong.

**Mistake: describing the image in words only.** The agent saw the render inline through the Read tool, but the user did not. *Correction:* include the file path and the public URL when both are available, or whichever one exists, so the user can open the image in Finder, Preview or a browser. This is a hard requirement.

**Mistake: sending a provider temp link when a better one exists.** Links on `tempfile.aiquickdraw.com` or `fal.media` are only a fallback while storage upload is incomplete. *Correction:* check the QuickDesign CLI's `storage_urls[0]`, which carries the R2 URL after upload. The skill says R2, `library.quickdesign.io` and `ext.quickdesign.io` URLs are stable, never expire and route via the QuickDesign CDN.

**Mistake: batching the edits.** Launching every segment's edit in parallel and showing three references together is not allowed. *Correction:* generate one edit, show it, get approval, render that segment in Seedance, and then start the next segment's edit.

**Mistake: asking a multiple-choice question in prose.** Decisions about model, style, aspect ratio or regenerate versus proceed are choices between alternatives. *Correction:* call the `AskUserQuestion` tool, which gives the user a clickable picker with tradeoffs and returns a structured answer. Any recommended option goes first, with `(Recommended)` appended to its label, as the tool's convention requires. Free-form replies remain the right form for open-ended approval, where the user may want to say what to change.